Beatriz leads a product team and wants Claude to file bugs in their issue tracker the way the team likes. She drafted a custom skill, a folder with a `SKILL.md` instruction file and optional scripts, and pasted her personal API key into one script so that it could reach the tracker.

That key has to come out. API keys, passwords, and other credentials don't belong in a skill's scripts or anywhere else in the skill, because everyone she shares the skill with receives its files.

When a script needs to reach an outside service, the right approach is to have Claude use a connector for that service instead. An MCP connector provides live data from another service, and each person signs in with their own account. Her skill can still tell Claude how to use the connector, such as which project new issues go in and which labels to use.